**Secret references: who saves them and where they work**

A secret reference is a `secret:<id>` value in a claude.ai credential that names an entry in the secrets file of Claude Code's self-hosted Agent Proxy. Saving one takes organization-wide permission to manage Claude Tag, the Slack integration, and permission for one Slack channel falls short. Seeing the form's checkbox for references takes a wider permission, to manage the whole organization. A saved reference functions only for sessions that pass through a self-hosted Agent Proxy.